A platform engineer at a game studio wants a nightly job that reads how Claude Code is set up for his organization and writes back a change when something has drifted. He keeps hunting for an ID to pass and finds none.

No ID is needed. In the Anthropic TypeScript SDK, the Claude Code managed settings configuration is a beta resource at `client.beta.organization.claudeCode.managedSettings.configuration`, and both of its methods take only a parameters object. `retrieve` sends GET to `/v1/organizations/claude_code/managed_settings/configuration` to read it, and `update` sends POST to that same path to change it. Each call returns a `BetaClaudeCodeManagedSettingsConfiguration`, so his job handles one type for the read and the write.

```typescript
const current = await client.beta.organization.claudeCode.managedSettings.configuration.retrieve({ ...params });
const changed = await client.beta.organization.claudeCode.managedSettings.configuration.update({ ...params });
```

Here `params` stands for each request's parameters.